# Design note: monitoring a fixed fleet of long-lived Claude Code runners

**Setting.** We run Claude Code cloud sessions in a self-hosted environment, a public beta feature of Team and Enterprise plans. Our runners, the processes that execute sessions on our hosts, form a fixed fleet with no on-demand orchestrator. They start with `--drain-grace-sec` above `0`, so they outlive their sessions.

**Throughput.** Because the runners persist, we can use their own counter:

```text
sum(rate(claude_code_self_hosted_runner_sessions_started_total[5m]))
```

This choice depends on the flag. If we move to one-shot runners (`--capacity 1`, default `--drain-grace-sec 0`), each process exits moments after its session, the series gains the same scrape-window problem as the end-of-session counters, and we must rely on the queued-sessions count instead.

**Utilization.** We compare `sum(claude_code_self_hosted_runner_active_sessions)` with `sum(claude_code_self_hosted_runner_capacity)`. These are gauges, valid at every scrape whatever the runner's lifetime, so this panel would survive a move to one-shot runners.

**Failures.** We apply `rate()` to `claude_code_self_hosted_runner_sessions_failed_total`, which is meaningful on runners that outlive their sessions. It remains a best-effort signal. It increments when a session's child process exits on its own with a non-zero code, after a crash or a setup failure following spawn. On one-shot runners a scrape would rarely catch it, and any non-zero reading would deserve investigation.

We also watch `session_init_errors_total`, since it is the only place where failures before spawn appear. A failed checkout hook, git preparation and token issues all belong there.

**Backlog.** There is no panel for this, because runners export no queue-depth series. On-call staff check the environment's **Activity** tab on the **Cloud environments** admin page (claude.ai/admin-settings/cloud-environments).